A mixed-reality studio's programmer has a host account with a raw streaming token and now needs to switch on the background-removal mask for a meeting. In the Zoom Windows Meeting SDK this is alpha channel mode, controlled through `IMeetingVideoController`. The Zoom plugin's raw video capture guide gets the controller from the meeting service, asks whether the mode can be enabled, and only then enables it. Success returns `SDKERR_SUCCESS`.

```cpp
IMeetingVideoController* videoCtrl = meetingService->GetMeetingVideoController();

if (videoCtrl->CanEnableAlphaChannelMode()) {
    SDKError err = videoCtrl->EnableAlphaChannelMode(true);
    if (err == SDKERR_SUCCESS) {
        std::cout << "[ALPHA] Alpha channel mode enabled" << std::endl;
    }
}

bool isEnabled = videoCtrl->IsAlphaChannelModeEnabled();
```

The two queries answer different questions: `CanEnableAlphaChannelMode()` says whether enabling is possible, while `IsAlphaChannelModeEnabled()` reports whether the mode is on at that moment.